Here is a whole Rust program that asks `claude-opus-5-6` a question over the Claude API and lets the server fall back if the request is refused. Because the feature is a beta, it uses the beta types, an explicit beta name and the beta client of the `anthropic` crate (also in beta). The setting that requests the fallback is `.fallbacks(BetaFallbacksParam::Default)`.

```rust
use anthropic::Client;
use anthropic::types::beta::messages::{BetaFallbacksParam, BetaMessageParam, MessageCreateParams};

#[tokio::main]
async fn main() -> anthropic::Result<()> {
    let client = Client::from_env()?;
    let params = MessageCreateParams::new("claude-opus-5-6", [BetaMessageParam::user("Hello")], 16000)
        .add_beta("server-side-fallback-2026-07-01")
        .fallbacks(BetaFallbacksParam::Default);
    let message = client.beta().messages().create(params).await?;
    println!("{}", message.text());
    Ok(())
}
```